**Tracking plugin installs in Claude Code**

To learn when users add plugins to Claude Code, and whether those plugins come from an official Anthropic marketplace, watch for the OpenTelemetry event written at the moment an installation completes, such as one started with `/plugin`. Filtering on `marketplace.is_official` equal to `"false"` isolates installs from marketplaces that aren't official, and `"true"` selects the official ones. Grouping by `install.trigger` splits installs into `"cli"` and `"ui"`. The event carrying these attributes is `claude_code.plugin_installed`.